Three engineers at a pet supply shop have each written tests for their shopping agent, and each used a different file layout. Their lead wants one format for all of them.

The `commerce-evals` skill, part of the commerce-builder Claude Code plugin in anthropics/commerce-agents, defines an eval case as JSON with these top-level fields:

```json
{
  "id": "<flow>-<nnn>-<behavior>",
  "priority": "critical | high | medium | low",
  "difficulty": "easy | medium | hard",
  "tags": ["..."],
  "skip": "<reason, when a case cannot run yet>",
  "state": {"seen_products": ["..."], "cart": [...], "memory": [...], "staged_changes": [...]},
  "turns": ["<the customer's or operator's message>", "..."],
  "expected": {"calls_tool": ["..."]},
  "notes": "<what the case pins and the fixture fact that decides it>"
}
```

Only one of the possible `expected` keys appears above. The skill is the one home of the case shape and the scorer names, and the plugin's `/author-commerce-evals` command refers to it, so the team's hand-written cases can follow the same definition the command uses.